Imagine that a colleague at a partner company sends you the ID of one of their claude.ai projects and asks you to label it with your client-matter number. The project belongs to their organization rather than yours, so the request comes back as a `404` error. An ID whose project was deleted gets the same answer, whether the request tries to look up labels or to change them. This is how the project tag endpoints of the Admin API behave. They are in beta for eligible Claude Enterprise organizations.